**Q: Surely Anthropic's CI status reports were good from the first version, since Claude can write that kind of skill in one go?**

Only half of that holds. Sachin Malhotra wrote on August 18, 2026 that Claude can one-shot a skill that generates a status report. However, Anthropic's CI team had to iterate several times on the report format for ci-weather, the agent that posts newsroom-style CI reports to a company-wide public channel. His explanation was that what makes a report readable is team-specific taste. He put it this way: "It's human communication, not plumbing."